**Answering Claude's multiple-choice questions**

Sometimes Claude Code presents a question with a list of options because Claude wants you to make a decision or clear something up. Selecting an option answers it. If none of the choices fit, the `Other` row accepts free text, so the listed options are not the only possible replies. The tool behind these multiple-choice questions is named `AskUserQuestion`.